**Reviewing flags before changing a reserve workbook**

Nothing in a reserve workbook should move until the person who approves the reserves has seen what was flagged. A user can ask for that order in the prompt itself, by ending the request with "Show me the flags before I touch anything." This is how the example prompt closes in Claude Academy's reserve review workflow, which divides the work in two: formula validation and anomaly flagging go to Claude, and approval of the reserves belongs to the user.